**Code review: the version floor of a library built on the Anthropic TypeScript SDK**

A pull request for an internal TypeScript library declared its requirements on anthropic-sdk-typescript as follows:

```text
Minimum SDK version: 0.69.0
Uses: output_format, APIError .type, stop_details,
      top-level cache control, withOptions,
      endpoint-specific base URLs
```

**Comment 1, structured outputs.** Version 0.69.0 (2025-11-14) added only the structured outputs beta. Support for Structured Outputs in the Messages API came in 0.72.0 (2026-01-29), and that release migrated to sending the message format in `output_config` rather than `output_format`. Please list `output_config` and change the library to match.

**Comment 2, errors and stops.** The `.type` field on `APIError`, which identifies the kind of error, was added in 0.81.0 (2026-03-31). Structured `stop_details` on message responses arrived a day later, in 0.82.0 (2026-04-01). Both are newer than the declared minimum.

**Comment 3, caching.** Top-level cache control, also called automatic caching, was added in 0.78.0 (2026-02-19), which is again above 0.69.0. It should not be confused with 1-hour TTL (time to live) cache control, which became generally available much earlier, in 0.60.0 (2025-08-13).

**Comment 4, client options.** These two items are fine. The `withOptions` helper dates from 0.50.0 (2025-05-09), and endpoint-specific base URLs date from 0.55.0 (2025-06-24).

**Requested change.** The newest dependency is `stop_details`, so the declaration should read:

```text
Minimum SDK version: 0.82.0
Uses: output_config, APIError .type, stop_details,
      top-level cache control, withOptions,
      endpoint-specific base URLs
```